An estimate resting on gut feel earns 50%, one with some evidence earns 80%, and one backed by data earns 100%. These low, medium and high levels express how sure a team is about its reach and impact estimates. A separate scale rates the effect on each person reached, rising from 0.25 (minimal) through 0.5 (low), 1 (medium) and 2 (high) to 3 (massive). The two scales are the Confidence and Impact dimensions of RICE (Reach, Impact, Confidence, Effort), as given by the roadmap-update skill in the Product Management plugin of anthropics/knowledge-work-plugins.